# How to add photos and screenshots to a chat with Claude

Claude, Anthropic's assistant, accepts images in four formats: JPEG, PNG, GIF and WebP. Confirm that your picture is in one of them, then attach it in whichever way suits you.

**From the chat box**

1. Click the "+" button, which sits in the lower left corner of the chat box.
2. Pick "Add files or photos" from the menu.
3. Select the files on your device.
4. Click "Open" to attach them.

Two shortcuts skip the menu. You can drag files and drop them straight into the chat window, and you can copy an image and paste it into Claude from your clipboard.

**From a phone or tablet app**

- In Claude for iOS, tap "+" and choose "Camera," "Photos," or "Files." Some versions label the last option "Add files."
- In Claude for Android, tap "+" and choose "Camera," "Photos," or "Files."

**Check the size before sending**

An image uploaded to a chat can measure up to 8000x8000 pixels. There is also a recommended minimum: results are best with images of 1000x1000 pixels or more, so avoid small or low-resolution pictures where you can. If you have both a 400x300 thumbnail and the 2400x1800 original, send the original.

The general chat limits cover images as well. One chat takes up to 20 files, and each file can be as large as 500MB. Members of an Enterprise organization that checks file uploads may have a smaller allowance of 30MB per file or lower.